**Our coding agent reuses a big cached system prompt. If one turn falls back from Claude fast mode to normal speed, what should I expect from caching?**

Expect a miss on that turn. Prompt caching lets requests reuse a shared prompt prefix, but requests at different speeds do not share cached prefixes. A prefix cached by calls sent with `speed: "fast"` (fast mode, Claude's higher output speed setting) is not available to the standard-speed retry, even though the model and the prompt text are unchanged.

Weigh that against simply waiting. The Anthropic SDK retries fast mode `429` errors up to two times by default, and the `retry-after` delay for fast mode rate limits is typically short. With a large cached prefix, the miss is a real cost of falling back.